One reading task comes ahead of the restore for some self-hosted Claude Managed Agents deployments. Swapping the database for a backup can strip away credentials, and there are rollback rules for grants that should be read first. This applies to you if the deployment relies on workload authorization grants, because their credentials are the ones that a restore can remove.